# The anatomy of an Agent Skill

Agent Skills is an open format for packaging instructions that an AI agent can use for a particular kind of task. The unit of the format is the skill, and a skill is a directory. One file has to be inside it: `SKILL.md`, which holds the skill's metadata and its instructions. Everything else is optional. An author may add `scripts/` for executable code, `references/` for documentation and `assets/` for templates and resources, and any other files or directories are allowed as well.

`SKILL.md` has two parts in a fixed order. YAML frontmatter comes first, and Markdown content follows it. The frontmatter is the block of structured fields at the top of the file. Six fields are defined, and only two of them are required: `name` and `description`. The remaining four, `license`, `compatibility`, `metadata` and `allowed-tools`, can be omitted, and `allowed-tools` is experimental.

The Markdown that follows the frontmatter is called the body, and it carries the instructions themselves. The format places no restrictions on how the body is laid out, so authors write whatever helps an agent perform the task effectively. Three kinds of section are recommended: step-by-step instructions, examples of inputs and outputs, and common edge cases.

Length deserves attention even though the layout is free. Once an agent has decided to activate a skill, it loads the entire `SKILL.md` file rather than selected parts. An author whose `SKILL.md` is growing long should consider splitting the content into separate files that `SKILL.md` refers to.